Two people want engineers trained in depth by Anthropic. One runs IT at a shipping company that is an Anthropic customer, and the other leads a practice at a services firm that is an Anthropic partner. Both ask how to get on the list.

The program they have in mind is the Frontier Deployed Engineer (FDE) Residency, part of Claude Frontier Academy. The FDE Residency is in early access with a select group of customers and partners, and Anthropic expects to expand the program to meet demand. In the meantime, each of them can register interest, through a different contact. The IT head, as a customer, goes to the company's Anthropic account team. The practice lead, as a partner, goes to the firm's partner manager. The Academy itself is nomination only, with a high bar for every program.